The build pipeline at a board-game publisher stamps each container image with a commit hash. The team wants to run the images for its rules-question agent through that same pipeline.

For self-hosted Claude Managed Agents on Kubernetes, the team does build the images itself, and it pushes them to a registry that the cluster can pull from. The tag can't be a commit hash, though. Both Helm charts expect images tagged with the release version, which appears in the release archive's name after the `v`.

```bash
REGISTRY=us-docker.pkg.dev/my-project/cma
TAG=1.2.3
```

Three images result: `$REGISTRY/cma-server-image:$TAG`, `$REGISTRY/cma-dispatcher:$TAG` and `$REGISTRY/cma-sandbox:$TAG`. The charts find them through the value `image.registry`, which takes the same string as `REGISTRY`:

```yaml
image:
  registry: us-docker.pkg.dev/my-project/cma
```

Both example values get replaced with the publisher's own registry and release version.